A ferry operator's Go developer needs to choose whether notes that the timetable agent erases in its sandbox also vanish for good. He worries that blocking removals will freeze new notes too.

It won't. Self-hosted Claude Managed Agents (beta) workers have one `EnvironmentWorker` option for this, and it decides only whether a local deletion reaches the memory store. Files still upload and download as usual. The option is `MemorySyncDeletions` in Go, `memory_sync_deletions` in Python and `memorySyncDeletions` in TypeScript.

| Python and TypeScript | Go | Effect |
| --- | --- | --- |
| `"enabled"` (default) | `environments.MemorySyncDeletionsEnabled` | Deletes after a later sync confirms the file is gone |
| `"log_only"` | `environments.MemorySyncDeletionsLogOnly` | Logs what it would delete |
| `"disabled"` | `environments.MemorySyncDeletionsDisabled` | Deletes nothing from the store |